**Designing storage for Access Transparency events that we want to verify later. What do we have to keep per event in order to get and check an inclusion proof?**

Keep the leaf index and the event bytes. The inclusion proof endpoint of Anthropic's transparency log (beta), `GET /v1/compliance/transparency_log/inclusion`, has no lookup by activity ID, so an ID alone cannot request a proof.

The endpoint takes `leaf_index`, the event's position in the log. That number arrives on the event itself, as `transparency_log_leaf_index`, when the Compliance API's Activity Feed serves it. The response holds the audit path hashes and the latest signed checkpoint. You then check the proof against the event bytes that you fetched from the feed.